Grace builds the standard Windows image for a parks department. Program staff have asked for the part of Claude Desktop that works through tasks as an agent, and she wants to know whether the image needs anything beyond the app and its Claude for Government registry settings.

The staff are describing Cowork, the agentic workspace in Claude Desktop. On Windows devices, Cowork requires the **Virtual Machine Platform** Windows optional feature, so Grace should make sure it is present on the machines whose users need Cowork. Cowork runs its commands in the app's own virtual machine, which includes Python.

The Windows fleet checklist for Claude for Government covers that feature and the remaining Windows prerequisites, and explains what to do if some devices are not ready for Cowork. Whether users get Cowork at all follows Product availability on the Config page of the portal.